# Code review: a Claude Code release-helper subagent

A teammate submitted this frontmatter for a project subagent in `.claude/agents/`:

```yaml
---
name: release-helper
description: Prepares release notes from recent commits
tools: Read, Grep, Bash, Skill
disallowedTools: Bash(git push *)
permissionMode: manual
cacheTtl: 1h
---
```

**`disallowedTools` removes more than intended.** The author wanted to block only pushes. An entry with a specifier, such as `Bash(git push *)`, still takes away the whole tool, so this subagent loses Bash entirely. The field shares the format of `tools` and subtracts from the inherited or specified list.

**`Skill` in `tools` is the wrong way to preload.** To have skills in context at startup, name them in the `skills` field, which injects each skill's full content and not merely its description. Unlisted project, user and plugin skills remain callable through the Skill tool.

**The `tools` format is fine.** A comma-separated string or a YAML list both work. Leaving the field out would inherit every tool available to subagents, and a list in which nothing resolves to a tool usually stops the launch with an error naming the entries.

**`permissionMode: manual` is valid.** It is an alias for `default`; the remaining values are `acceptEdits`, `auto`, `dontAsk`, `bypassPermissions` and `plan`. If this file later ships as a plugin subagent, the field is ignored.

**`cacheTtl` is misplaced.** It belongs inside the `experimental` map:

```yaml
experimental:
  cacheTtl: 1h
```

This key picks the prompt cache lifetime for the subagent's requests and needs Claude Code v2.1.248 or later. Only `5m` and `1h` count, `1h` is ignored while the Claude subscription is using usage credits, and the field is read only from subagent files.